# Incident review: a desktop connection left open after a rejected screenshot

**System.** A TypeScript agent uses the computer toolset, a beta feature of the Anthropic TypeScript SDK. Its driver, the class that operates the desktop, extends `BetaAbstractComputerToolset20260801` and runs under the tool runner with `claude-opus-5-6`.

**What happened.** The team moved the agent to a larger display. The driver kept returning captures at native size, one capture went over the model's image limits, and the Claude API rejected it. A rejected image ends the run. The script closed the desktop only on the line after its loop, and that line was never reached.

**Cause 1: unscaled images.** The team assumed the SDK would shrink captures, but it neither reads nor resizes images. Scaling every screenshot and every `zoom` image is the driver's job. The fix picks one screenshot size, matches it to the display's aspect ratio, and holds it for the entire session: 1280x720 for the 2560x1440 display. Long runs need more margin, because once a request carries more than 20 images the API applies a stricter limit to each of them.

**Cause 2: cleanup on the success path only.** The loop now sits in `try`, with the close in `finally`:

```typescript
try {
  const runner = client.beta.messages.toolRunner({
    model: "claude-opus-5-6",
    max_tokens: 1024,
    tools: [desktop],
    messages: [{ role: "user", content: "Open the calculator and compute 17 * 23." }]
  });
  for await (const message of runner) {
    console.log(message);
  }
} finally {
  await desktop.close();
}
```

**Related fix.** The driver's override had dropped its own display connection first. The order is now reversed, so no tool call can still be using the desktop when the connection goes away:

```typescript
override async close(): Promise<void> {
  await super.close();
  await this.display.close();
}
```

Here `this.display` is the team's own wrapper around the desktop.